**Q: I'm a bit skeptical. Is there a concrete case where re-ranking with Claude beats plain hybrid search?**

Take the query "What did the eng team do with INC-2023-Q4-011?", used in the Claude Academy course "Claude with Amazon Bedrock". Hybrid search, which merges results from a vector index and a BM25 index, might return the cybersecurity section first, even though the software engineering section is more relevant to this question. Re-ranking sends the merged results and the question to Claude and asks for them in order of relevance. Claude understands the context and can identify that a query about the engineering team should prioritize the software engineering section over other sections that merely mention the incident. Testing with this query should show more relevant results at the top.